The current-against-proposed performance comparison in the portfolio-rebalance-review drift-analysis template of Anthropic's Claude for Financial Advisors plugin is framed as a look backward. In the template's words, "This is how the proposed allocation would have behaved over a period that has already happened, not a claim about how it will behave." The comparison sits under "Before / After" and is included only when the advisor asked for it and the proposed book was saved.